Reviewing a pull request that adds Zoom video support to an Android app, a tech lead wants to know where setup code should live and what has to be cleaned up afterward. Two of the hard guardrails in the Zoom plugin's `contact-center/android` skill answer this for the Zoom Contact Center SDK for Android. The first is to initialize the SDK in `Application.onCreate`. The second is to release services on teardown. Because the skill labels them hard guardrails, the reviewer treats both as requirements: she confirms that initialization happens in `Application.onCreate`, then checks that services such as the one from `getZoomCCVideoService()` are released at teardown. The skill also links a file on the topic, `concepts/sdk-lifecycle.md`.